A developer named Tomás has added a text box to his itinerary viewer so that travelers can type things like "redo this with fewer museum visits." The viewer runs inside Claude as an MCP App, an interactive interface shown within the conversation, and the box now sits right above Claude's own chat input.

The text box should go. An MCP App pushes these interactions to Claude's chat input instead of handling them itself:

- Text entry and freeform input
- Follow-up questions or requests for clarification
- Requests to modify, refine, or redo something
- Navigation to different contexts or topics
- Anything that benefits from Claude's interpretation

The traveler's request is freeform text and also asks for a redo, so it belongs in chat on two counts. Chat inputs that replicate Claude's own features are also a pattern to avoid in MCP Apps. Tomás can keep direct controls, such as collapsing a day's details, in the app.